# How to read a chat and its files with the Compliance API

Anthropic's Compliance API lets you work from a list of Claude chats down to the bytes of a single file. Each step below uses a GET request under `/v1/compliance/apps/chats`.

**1. List the chats.**

```
GET /v1/compliance/apps/chats
```

List chats returns chat metadata and offers filtering for targeted compliance review. Results come back in chronological order, time ascending, according to the `order_by` key. When two chats tie on that key, their ids decide the order. The `ChatListResponse` object carries metadata for listing chats and leaves the messages out.

**2. Fetch one chat's messages.**

```
GET /v1/compliance/apps/chats/{claude_chat_id}/messages
```

Put the chat's ID in place of `{claude_chat_id}`. Get chat messages retrieves two things for that chat: its message history and its file metadata.

**3. Look up a file without downloading it.**

```
GET /v1/compliance/apps/chats/files/{claude_file_id}
```

Get file metadata describes a file that is referenced in chat messages. The file's content is not downloaded by this call. The path identifies the file by `claude_file_id` and contains no chat ID.

**4. Download the file.**

```
GET /v1/compliance/apps/chats/files/{claude_file_id}/content
```

Adding `/content` to the metadata path gives its sibling endpoint, Download file content, which delivers the binary content of the same file. Use it when you need the bytes themselves.